The Explanatory Output Style plugin, which recreates Claude Code's deprecated Explanatory output style, carries a warning near the top of its README: "Do not install this plugin unless you are fine with incurring the token cost of this plugin's additional instructions and output." The warning names two sources of cost. One is the set of instructions that the plugin adds at the start of each session, and the other is the extra output that those instructions request.